**Questions and answers: leverage without headcount**

The answers here report the positions taken in Anthropic's "The founder's playbook: Building an AI-native startup."

**How small are early-stage startups in 2026?**
The playbook calls them extremely lean by design. Often the company is just the founder, or the founder and a few others. Under the traditional model, by contrast, a startup was assumed to need engineers, salespeople and ops people, and headcount was taken as evidence of organizational momentum and product maturity.

**How far can a company get before it hires?**
A startup that centers both technical and organizational development on AI as infrastructure can reach product validation, early revenue or even profitability before it scales the team, according to the playbook.

**Where does AI make the difference?**
Three areas are singled out as helping a startup function like a much larger organization. They are research, agentic coding (directing AI in plain language to build software), and the automation of workflows for key business operations.

**How quickly can an idea become a product?**
With agentic coding, the playbook claims, the timeline from "I have an idea" to "I have a product" is now measured in days, not months. AI handles the construction of real infrastructure that is ready for real users, and the founder's role centers on what to build and why.

**What does a founder gain by using all three capabilities well?**
The startup can operate with far more leverage than its headcount suggests, and the founder can dedicate the majority of their time and bandwidth to the work that matters.

**Does this happen automatically?**
It does not. The playbook cautions that the work doesn't happen on autopilot, and that the founder orchestrating these AI tools needs to know both how and when to apply them.